A medical writer on deadline needs protocol wording that says who decides whether a side effect was foreseen, and by what standard. The clinical trial protocol template in the clinical-trial-protocol skill of Anthropic's anthropics/healthcare repository offers example text for section 8.3.3.3, Expectedness, provided as a guide to customize as needed:

"<Insert role> will be responsible for determining whether an adverse event (AE) is expected or unexpected. An AE will be considered unexpected if the nature, severity, or frequency of the event is not consistent with the risk information previously described for the study intervention."

Angle brackets in the template's example text mark information to be filled in, so the writer replaces `<Insert role>` with the role that makes the determination in this trial. The wording names three grounds for calling an event unexpected: nature, severity and frequency. Example text can be kept as written, tailored, or deleted if inappropriate.